**Worked Example: From a Linear Ticket to a Finding with Subtext**

Suppose a developer has a Linear ticket about a bug in a production web application, and the ticket contains a link to a Subtext session. Subtext is session replay built for AI agents. The steps below follow the workflow described in its Claude marketplace listing.

1. **The developer hands over the link.** The agent receives the Subtext session link from the ticket. A link from a Sentry issue, a support thread or a PR (pull request) would serve equally well, since the idea is to use whatever place the agent already looks.

2. **The agent calls session tools directly.** These tools let it open a session, jump to a moment, and inspect and compare state. The connector's review tools are `review-list-sessions`, `review-open`, `review-summary`, `review-zoom`, `review-snapshot` and `review-close`. According to the listing, the session tools are purpose-built for moving through dense session data efficiently, and they use fewer tokens than aiming a general agent at raw replay.

3. **The agent gathers evidence.** After jumping to the right moment, it inspects screenshots and accessibility trees, diffs the state of the DOM (the page's document structure), and reads console and network activity. The purpose of all this is to find the root cause of the bug.

4. **The agent delivers a result.** The listing names two outcomes: the agent files the fix, or it hands the finding to the developer.

5. **The developer reviews.** What the developer examines is the agent's answer rather than the replay itself.